**Q: If I destroy Anthropic External Storage that's still in use, I believe the destroy fails and Terraform keeps tracking it. True?**

True. The Anthropic API refuses to delete External Storage that is in use. When a Terraform destroy of `anthropic_beta_external_storage` meets that refusal, it fails with the API's message, and Terraform keeps the storage in its state.

A change that replaces the storage behaves the same way in the Anthropic Terraform provider: it fails with the API's message and the storage stays in state. One caution applies to storage in the `draining` status, where a refused delete can start a removal that cannot be undone.